**Five SDKs that raise a failed non-streaming retry's error**

`BetaRefusalFallbackMiddleware` (Python), `betaRefusalFallbackMiddleware()` (TypeScript) and `BetaRefusalFallbackInterceptor` (Java) raise the error when a non-streaming retry on a fallback model fails. `betafallback.BetaRefusalFallbackMiddleware()` (Go) and `RefusalFallbackMiddleware` (PHP) raise it too, with one extra step: if the error was a 400 and the retry included a credit token, the retry is first repeated once without that token. All five are versions of the Claude SDKs' beta client-side refusal fallback middleware.